**Q: If business staff are building their own apps on Spring.new, how much can they and their organization see of the process?**

Spring.new's platform has transparency features that show each development step. Anthropic's customer story says these features build user confidence. It also calls this visibility crucial for enterprise adoption, because it allows organizations to maintain security standards while empowering business users. Spring.new lets business teams create custom applications through natural language prompts, with Claude on Google Cloud's Vertex AI doing the building, and the story credits Claude on Vertex AI's reliable performance with ensuring that these complex processes complete successfully.